When Claude Code is handed an XLSX export of a TRES Finance report, the checks worth running depend on which report it is. The TRES Finance plugin handles this with one checklist per report type, and Claude is told to work through whichever checklist matches the report it has recognized. These checklists make up the Report Analysis Playbook, the file `references/analysis-playbook.md` that belongs to the plugin's tres-report-analyzer skill.